An in-house counsel has a prep session coming up with the company's former procurement director. The full timeline covers many people, and he needs only what touched this one person and in what order.

The chronology skill of the litigation-legal plugin in Anthropic's claude-for-legal repository offers a witness-specific variant, produced on request. Its argument hint shows the format option, where `[name]` stands for the witness:

```
[slug] [--format=working|sof|witness-[name]]
```

This variant filters to events where the named witness is sender, recipient, attendee or subject. An email the director wrote, an email she received, a meeting she attended and an event that concerned her would all qualify, while events in which she holds none of those four roles are left out. The result feeds witness prep and helps reconstruct what a witness knew when, which is the question he needs answered before the session.